Naming base, upside and downside scenarios together in one Claude request keeps the three cases on the same driver tree, the shared structure of drivers behind the forecast. With that structure held constant, the cases differ only in their assumptions, which are the inputs you can defend. Claude Academy's forecast scenarios prompt does this with the words "run base, upside, and downside scenarios."